Pods in the EKS cluster of a grocery-delivery app already receive signed identity tokens, and the developer wants Anthropic to recognize the cluster as a signer it can believe. The first draft of the setup used the company's homepage as the provider's address.

The resource to create in Workload Identity Federation is a federation issuer (`fdis_...`). It registers an OpenID Connect identity provider with the Anthropic organization, so that JWTs signed by the provider may assert workload identity. It takes two settings: an issuer URL, and a JWKS source that tells Anthropic how to get the public keys for verifying signatures.

The issuer URL has to be the exact `iss` claim value that appears in the provider's JWTs, so the homepage won't do. An EKS value looks like `https://oidc.eks.us-west-2.amazonaws.com/id/EXAMPLE`. For GitHub Actions, it is `https://token.actions.githubusercontent.com`.